**`ANTHROPIC_CUSTOM_HEADERS` and sensitive headers**

`ANTHROPIC_CUSTOM_HEADERS`, the Claude Code environment variable that adds custom headers to requests, gets special handling for certain headers. A value that sets a credential header, an org or tenant header, a routing header, or an API-behavior header counts as a setting that needs approval when server-managed settings deliver it. `Authorization` and `Host` are examples. When such a value comes from project or local settings, it follows Claude Code's rules for when `env` values apply.